**VM execution for Claude Code with nothing to provision**

Suppose you are on a device without a development environment and want to hand Claude Code a task, or you want its commands to run inside a virtual machine but do not want to build and operate one. A dedicated VM of your own takes high setup effort. The alternative lets Anthropic manage the VM by default, provided you have a Claude subscription and, for work in a GitHub repository, a connected GitHub account. That alternative is a Claude Code cloud session.